A `wag` credential, stored in a vault, gives sessions in self-hosted Claude Managed Agents access to an MCP server through a workload authorization grant (beta). A restore can remove such a credential. Once it's gone, sessions go on calling the MCP server that it covered, using another credential or no credential at all. Operators rolling back an upgrade should plan for this risk.